A game studio sets some Claude Code rules in claude.ai and others in a file on each workstation, and it wants both to count. Tomasz, the platform engineer, set `managedSourcesBehavior` to `"merge"` in the highest-ranked source and now wants proof that it worked. (That setting is appropriate only when developers can't create or edit an MDM policy or managed settings file themselves.)

In Claude Code v2.1.242 or later, he runs `/status` in the CLI and reads `Setting sources`. A value such as `(remote + file, merged)`, or any other list ending in `, merged`, means the organization composes every managed source and Claude Code merged the listed ones into the policy. The list has one blind spot: a lower-ranked source can still supply `env` variables without being named in it.